The Open Cybersecurity Schema Framework (OCSF) is an open schema for security events. Security posture activities from Anthropic's Compliance API can be translated into OCSF classes and attributes by following a defined mapping. That translation runs in your own pipeline, at the point after you read the activities from the Compliance API and before you store them.